`hipaa-default` is a Claude Code mod, a plugin whose behaviour lives in a hooks module. It refuses, with no prompt, a plugin's or a settings hook's own call to an MCP or connector tool that an administrator blocked, and its own call to any tool, file or process where a managed deny rule covers the call. Plugins and hooks that are the organization's are exempt. For an organization under HIPAA the mod is seated first of all, unless managed `enabledPlugins` turns it off.